**Workload Identity Federation, enabled in one workspace**

Workload Identity Federation is the preferred way for an application to authenticate to the Claude API when it runs Claude Managed Agents (beta). The recommended setup is a federation rule that is enabled in one workspace only. Where federation can't be used, the fallback is an API key, and that key should likewise be scoped to a single workspace.